RailCore, the Indian Railways plugin for Claude, appears in the Claude marketplace under two categories, Travel and Trips. Its developer tier is Verified. In the marketplace, Verified plugins are those that come from developers whose identity Anthropic has verified, and the developer named on this plugin's listing is RailCore.